**Repeating work on a schedule with Claude Code**

Morning PR reviews, overnight CI failure analysis, and weekly dependency audits are jobs that come around again and again, and Claude Code can run Claude on a recurring schedule to handle them. Where the job should run decides between the two best options. Work that has to continue while the computer is off suits Cloud scheduled tasks, previously known as routines. Work that needs local files and tools directly suits Desktop scheduled tasks.